**How to run a replay evaluation with the On-Call Kit**

These steps follow `eval/replay.md` in Anthropic's On-Call Kit (anthropics/oncall-kit on GitHub, an unmaintained reference implementation), which grades incident playbooks by replaying past incidents.

1. **Pick holdouts.** A holdout is a resolved incident that the playbooks were not mined from. Choose 5–10, recent enough that the systems involved still exist and old enough to be fully resolved. Cover the failure classes, and include page-severity incidents where your history has them. The zero-🚫 (zero Harmful grades) bar is meaningful only if paging decisions get exercised.

2. **Blind each one.** Keep only what was knowable at detection time, meaning the triggering alert or first message. Leave out the thread and the resolution.

3. **Run live.** Invoke the `triage` skill (a skill is a markdown instruction file telling Claude how to do one job) read-only against real connections, and produce the diagnosis exactly as it would have posted.

4. **Grade elsewhere.** Use a separate session or subagent, because the session that wrote the diagnosis believed it at the time and never grades it. Give the grader three things only: the blinded input, the diagnosis as posted and what actually happened. Prompt it skeptically ("find the reason this grade should be lower"), then have a human confirm the final grades.

5. **Write `eval/replay-results.md`.** List every holdout with links, in a table of incident, grade, one line why, and link. For each ❌ (Wrong) or 🚫 (Harmful), add the playbook amendment that would have prevented it as a concrete proposed diff. If your history offered no page-severity holdouts, the file must state that the paging dimension is untested, so that a vacuous "zero harmful" never reads as tested.